**Q: My tool got a file argument with a size but no bytes, and the call says nothing about uploads. Should I run the tool anyway?**

Don't run it. If your MCP server advertises `upload` under the experimental `io.modelcontextprotocol/files` extension, the `tools/call` request doesn't declare `upload` in `params._meta`, and a file argument (one that takes a user's file) has a `size` above 0 and no `data`, return error `-32021`.

`data` is the extension's field for a file's bytes in the call itself. Missing `data` isn't a problem on its own: Claude doesn't send it in a call that declares `upload`. In that case, your Claude connector responds with an upload target, and the bytes go to your storage before Claude calls the tool again.